**A colleague told me Hermoso affiliate commission can continue after a customer's first payment, for as long as five years. True?**

That matches what the Hermoso Creators & Affiliates plugin listing on the Claude marketplace says. In a Hermoso affiliate program, which pays commission on sales, the commission "can keep paying on a customer's later payments for up to 60 months." Sixty months is five years. Note the wording, however: "can" and "up to" make 60 months the ceiling, so it is the longest period the listing describes and not a promise that every program pays for that long.